**Versioning a Claude Code plugin by commit SHA**

An author who would rather not edit a number at each release can let Claude Code identify a plugin's version by its commit SHA. This works when the plugin's marketplace, the JSON catalog that lists it, is git-hosted. The alternative is a value that the author increments for every single release. The choice comes down to one field in `plugin.json`: leave `version` out to get the commit SHA, or set `version` and keep raising it.